Priya runs IT for a logistics company on Claude Enterprise. A new dispatcher started on Monday, and Priya wants her onboarding script to place that person in the same access group as the rest of the dispatch team, without anyone doing it by hand.

The Claude API has an endpoint for this job: Add RBAC Group Member, which adds a User to an RBAC Group. Her script sends a `POST` request to this path:

```
POST /v1/organizations/rbac_groups/{rbac_group_id}/members
```

The group's ID fills the path, and the dispatcher's ID goes in the body as `user_id`. The endpoint is open to Priya because her company is a Claude Enterprise organization; it is available to those organizations only. It also cannot change groups provisioned by an identity provider (source type `"scim"`).